# Following one session across the boundary of a self-hosted sandbox

Claude Managed Agents runs tools in an environment, and there are two types. Under `config.type: "cloud"`, Anthropic runs the container. Under `config.type: "self_hosted"`, tools execute on infrastructure you control. Here is a self-hosted session in which an agent fixes a failing test, told in order.

**The work arrives.** A worker process on your side has been long-polling Anthropic's work queue, and it picks up the session from there. The connection started on your machine. Anthropic never dials into your network.

**The sandbox is stocked.** The agent's skills and the contents of any attached memory stores are kept by Anthropic, even for a self-hosted environment. Copies are placed in your sandbox for the session.

**The agent runs the tests.** The agent loop, which stays on Anthropic's orchestration layer, asks for a bash command. The command executes in your container, so filesystem contents and the sandbox's network egress stay in your environment. The tool's input and output do travel through Anthropic's control plane, because the model has to see the test report to act on it.

**The agent looks up an error message.** A `web_search` or `web_fetch` call never touches your container. Both tools run on Anthropic's servers in either environment type.

**The agent edits a file and records a note.** The file operation happens on your disk, and its result goes back to the model like any other tool output. A change written to a memory store syncs back to Anthropic.

Self-hosting therefore suits the case where bash, file operations and code must run in your own container. It does not make the whole session local.